# Keeping `/workspace` files through an unpause

Two steps in bringing back a paused agent on a self-hosted Claude Managed Agents server can cost a session its `/workspace` volume: the unpause itself and archiving.

**The unpause.** A session that is past its idle limit can lose `/workspace` soon after the agent becomes active. An administrator resets the idle time by sending an update with no changes, once the agent is `paused` and just before unpausing. In the Python SDK:

```python
client = Anthropic()

for session in client.beta.sessions.list(
    agent_id="agent_local_011CYm1BLqPXpQRk5khsSXrs", statuses=["idle"]
):
    print(session.id, client.beta.sessions.update(session.id).updated_at)
```

Stop every sandbox that you suspect before unpausing as well, because one that still runs can regain Git and gateway access.

**Archiving.** There are good reasons to archive. After the next message, an interrupted call can run again in a sandbox with the same `/workspace`, or the server can repeat a failed or empty model call, letting tools run before the agent reads the message. A late or repeated tool result can also restart a failed model call. A session that stopped at its budget can continue its turn when someone raises or removes that budget. Archiving prevents all of these, and for the budget case it needs no new pause.

The price is that archiving can't be undone and the volume can disappear at the stack's next check, possibly at once. For a paused agent, follow all the sandbox stop steps, copy the files, and then archive. With the built-in roles, only an administrator can archive during an administrator's pause.

If you'd rather keep a session, hold back your applications and your own workers until its unfinished turn has been ended.